Evolving classification categories are one sign that Claude, rather than a traditional machine learning (ML) approach, fits a support ticket routing task. Claude easily accommodates a revised class definition or a class that did not exist before, and it does so without extensive relabeling of training data. An established traditional ML approach behaves differently: altering it is laborious and data-intensive. The difference matters when a product or its customers' needs change over time.